**Switching off the web tools in Claude Managed Agents**

*My agent should keep its file and shell tools but lose web search and URL fetching. How?*

Add an entry for each of those tools to the `configs` array of the built-in toolset, `agent_toolset_20260401`, and set `enabled` to `false`:

```json
{
  "type": "agent_toolset_20260401",
  "configs": [
    { "name": "web_fetch", "enabled": false },
    { "name": "web_search", "enabled": false }
  ]
}
```

This object belongs in the agent's `tools` array. Claude Managed Agents (beta) enables the toolset's tools by default, so `bash`, `read`, `write`, `edit`, `glob` and `grep` stay available. The same pattern disables any other built-in tool: use its name and `enabled: false`.